CoinMarketCap MCP supports technical analysis of cryptocurrency markets, according to the CoinMarketCap plugin's listing in the Claude marketplace. The listing names four methods: moving averages, MACD (moving average convergence divergence), RSI (relative strength index) and Fibonacci levels. Technical analysis is one of several areas that the plugin covers, alongside price quotes, news, on-chain metrics and derivatives data.